**Comparing IZoomVideoSDK methods by what they return**

`IZoomVideoSDK` is the main interface of the Zoom Video SDK for Windows. Its lifecycle, session and utility methods, as declared in the Zoom plugin's Windows API reference, fall into four groups by return type, and the type determines how C++ calling code reads the result.

| Return type | Method | Category |
|---|---|---|
| `ZoomVideoSDKErrors` | `initialize(ZoomVideoSDKInitParams& params)` | Lifecycle |
| `ZoomVideoSDKErrors` | `cleanup()` | Lifecycle |
| `ZoomVideoSDKErrors` | `leaveSession(bool end)` | Session management |
| `ZoomVideoSDKErrors` | `cleanAllExportedLogs()` | Utility |
| `IZoomVideoSDKSession*` | `joinSession(ZoomVideoSDKSessionContext& params)` | Session management |
| `IZoomVideoSDKSession*` | `getSessionInfo()` | Session management |
| `bool` | `isInSession()` | Session management |
| `const zchar_t*` | `getSDKVersion()` | Utility |
| `const zchar_t*` | `exportLog()` | Utility |

The two lifecycle calls are symmetric, since `initialize` and `cleanup` each give back an SDK error value. Joining and leaving are not symmetric. A join produces a pointer to the session object, whereas a leave produces a `ZoomVideoSDKErrors` result.

Two methods answer questions about the current session in different ways. `isInSession()` gives a true or false answer, and `getSessionInfo()` supplies the session object itself.

A similar split runs through the log utilities. `exportLog()` returns a `const zchar_t*` string, the same type as `getSDKVersion()`, while `cleanAllExportedLogs()` returns an error value. The similarly named `cleanup()` is classed as a lifecycle method and not as a log utility.